`rpg-maker-helper` is the skill included in RPG Maker Helper, a Claude marketplace plugin by oasis-b. Its description says to use it when a user works on an RPG Maker MV or MZ game, asks how something in their project works, asks why an event, door, quest or switch does not do what they expect, or wants bugs found.